**Go and Java thread helpers side by side**

The Go and Java message thread helpers both take typed creation params. They manage a message thread, the beta Messages API feature that stores a conversation on the server. Go (`github.com/anthropics/anthropic-sdk-go/v2` v2.2.0 or later) also types the send call and takes a `ctx`, while Java (3.2.0 or later) uses a builder and sends a string.

```go
client.Beta.Messages.NewThread(anthropic.BetaMessageThreadCreateParams{...})
thread.Send(ctx, anthropic.BetaMessageThreadSendParams{...})
```

```java
client.beta().messages().thread(ThreadCreateParams.builder()...build())
thread.send("...")
```